**I'm calling `computer_20251124` from an Anthropic SDK, with the bash and text editor tools in the same request. Does each tool need its own beta header, and where does the header go?**

No, the computer use tool is the only one of the three that needs it. Bash and the text editor can share the request without a header of their own.

For either earlier computer use version, make the call through the SDK's beta namespace and supply the header value through `betas`. Some languages spell that option differently:

- C# and Go: `Betas`
- Java: `.addBeta()`
- Rust: `.add_beta()`

The value depends on the tool version: `computer-use-2025-11-24` goes with `computer_20251124`, and `computer-use-2025-01-24` goes with `computer_20250124`. Both versions are in beta, so include the value on every request.